A front-end developer on a Mac runs Claude Code with the sandbox turned on. She asks for her local dev server to be started, and it fails because it can't bind its port. She has no idea which setting governs that.

Claude Code 2.1.281 improved the sandbox guidance on macOS for this exact failure. When a local dev server can't bind a port, Claude now points to this setting:

```
sandbox.network.allowLocalBinding
```

That gives her the name to look up and review in her sandbox configuration, instead of leaving her to search for it herself. The change is to the guidance Claude gives, and it is specific to macOS and to the case of a local dev server that can't bind a port.